Safety Cases and messages each have a troubleshooting rule tied to the bucket in Enterprise Frontier Safeguards (EFS) on Claude Platform. For a 403 error on responding to a Safety Case, the platform leaves the response to the customer if the customer reviews that Safety Case from their own bucket. For a 404 error on reading a message, a platform that holds the bucket looks there for the message's Transcript, while a customer who holds the bucket reviews it themselves.